Claude Managed Agents is a pre-built, configurable agent harness that runs in managed infrastructure, and it is best suited to long-running tasks and asynchronous work. It is one of two ways that Anthropic offers for building with Claude. The other is the Messages API, which gives direct model prompting access and fits custom agent loops and projects that need fine-grained control.